Sofia manages a small product team and is filling in next year's calendar. One line item is the Claude Code slash commands her developers publish to a marketplace, and she asks how often new versions should go out.

A suggested rhythm appears in the plugin-dev plugin's command-development skill, in the version strategy of its marketplace-considerations reference:

```markdown
Release schedule:
- Patches: As needed
- Minors: Monthly
- Majors: Annually or as needed
```

The three terms come from the same strategy. Patches (x.y.Z) are bug fixes with no user-facing changes, and they ship whenever they are needed. Minor versions (x.Y.0) add backward-compatible features and ship monthly. Major versions (X.0.0) contain breaking changes and ship annually or as needed. Following that suggestion, Sofia would pencil in a feature release each month, allow for roughly one breaking release in the year, and leave bug fixes unscheduled.